A developer who holds a Developer API key can still run the Claude docs' cURL samples that were written for CLI sign-in, after one header edit. Put the key in the `ANTHROPIC_API_KEY` environment variable and make the request send `Authorization: Bearer $ANTHROPIC_API_KEY`. The line being replaced, which marks a sample as using CLI sign-in, is `Authorization: Bearer $(ant auth print-credentials --access-token)`. Organization-scoped keys additionally require each Claude API sample to name a workspace.